**I'm new to this and work at a manufacturing company. A colleague told me Anthropic's spec for AI agents controlling instruments is only for science labs. Were manufacturers left out?**

Manufacturers were included. The specification is the Model Hardware Standard (MHS), which is meant to let AI agents safely operate lab and manufacturing devices. When its research preview was announced on Aug 27, 2026, Anthropic opened it to a first group made up of scientific research labs and advanced manufacturers. Access to the MHS preview was by application, so a company that wanted to take part had to apply. The announcement labeled MHS as Beta.